# Bypasses that Claude Code cannot close by itself

An organization can manage Claude Code in the terminal from the Enterprise Admin Console. A developer needs no administrator access to work around the console's settings. Some workarounds are limited by a key in the computer's managed settings, which are kept on the machine beside the console settings, or by a key in the organization's console JSON. Others are limited only by controls outside Claude Code.

Three cases fall wholly or partly in that second group.

The first is a changed startup. The sign-in keys are checked on the developer's computer, so a developer who alters how Claude Code starts can run sessions on the Anthropic API under another login, and the console settings don't apply to them. When developers have no need for direct access to the Anthropic API, an `allowedProviders` value that omits `"anthropic"` in the computer's managed settings limits this. When they do need that access, only outside controls help.

The second is an intercepting proxy. With their own proxy and certificate authority in the path, a developer can have the proxy answer in place of Anthropic, and Claude Code can then accept settings that Anthropic never sent. Only controls outside Claude Code limit this.

The third is `claude mcp serve`, a command that opens Claude Code's tools to another program. Calls from that program skip the organization's permission rules. The sandbox that comes from the **Allowed egress hosts** field still applies, but the bypass itself is limited only from outside Claude Code.

Budgets, rate limits and a log of each model request also need a component apart from the console settings: an organization enforces those with an LLM gateway.